A computer science student, Tomasz, is writing his first Claude Code plugin and is unsure how to lay out the file that says what should happen at which moment.

The examples in "Common Hook Patterns", a reference file of the plugin-dev plugin in Anthropic's anthropics/claude-plugins-official repository, all share one JSON shape. The top-level keys are event names such as `PreToolUse`, `PostToolUse`, `Stop`, `SessionStart` or `Notification`. Each event holds an array of entries, and each entry has a `matcher` and a `hooks` array. A hook comes in one of two forms: `"type": "prompt"` with a `prompt` string of written instructions, or `"type": "command"` with a `command` string to run.

```json
{
  "PreToolUse": [
    {
      "matcher": "Write|Edit",
      "hooks": [
        {
          "type": "prompt",
          "prompt": "Validate file write safety"
        }
      ]
    }
  ]
}
```

To run a script instead, Tomasz replaces the inner object with one such as `{"type": "command", "command": "bash ${CLAUDE_PLUGIN_ROOT}/scripts/load-context.sh"}`.